**No dedicated request for ending an async tool call**

Ending an async tool call on the Claude API means writing a `failed` result, and that result needs no request of its own. For a conversation that the application has stopped working on, storing the result in `messages` is enough, because it takes effect whenever the conversation is next sent. For a conversation that carries on while a single call is ended, the result travels in the next request that the application makes.